**Design note: an integration that reads Security posture through the Compliance API**

An integration that calls the Compliance API's Security posture endpoint is affected by the state of the Security posture page in claude.ai, and is unaffected by who may view that page.

*Member access plays no part.* In answering a call, the Compliance API does not check any member's access to the Security posture page. Giving someone **Can view** or **Can manage**, the two settings in the **Security posture** row of a custom role's **Admin permissions** tab, is therefore a decision about the page and not a step toward making API calls succeed.

*The off switch does matter.* The page's header row ends with an actions menu that contains **Turn off Security Center**. Once the page has been turned off, the Security posture endpoint returns 404 for the organization, and it keeps doing so until the page is turned on again. The integration should treat a turned-off page as one possible cause of a 404 from this endpoint.

*Who can cause and end the outage.* An **Owner**, a **Primary owner**, or a member whose custom role has **Owner access** can turn the page off and on, in addition to seeing it, attesting and clearing attestations.

*What people see meanwhile.* Everyone who can see the page gets no results and the message **Security Center is off**. The members able to toggle it also get a **Turn on** button. Those whose access comes solely from the **Security posture** row have no such button and read a notice to ask an organization owner. The integration's runbook should name someone from the first group as the contact.